Every call from a Rust chess-commentary bot to Claude Opus 4.6 on Amazon Bedrock comes back as a 400 error, though the AWS credentials check out and the region is set. The client builder sets a region and nothing more.

The latest Anthropic SDK sends API version `2026-10-21` by default, and models numbered 4.6 or lower don't support it on Bedrock's `bedrock-runtime` endpoint. For those models, the Rust builder has to set the `anthropic-version` header to `bedrock-2023-05-31`:

```rust
use anthropic::{
    platforms::bedrock,
    types::messages::{MessageCreateParams, MessageParam},
};

#[tokio::main]
async fn main() -> anthropic::Result<()> {
    let client = bedrock::ClientBuilder::from_env()
        .region("us-west-2")
        .default_header("anthropic-version", "bedrock-2023-05-31")
        .build()?;

    let question = MessageParam::user("Comment on the opening 1. e4 c5");
    let params = MessageCreateParams::builder()
        .model("global.anthropic.claude-opus-4-6-v1")
        .max_tokens(256)
        .messages([question])
        .build();
    let message = client.messages().create(params).await?;
    Ok(())
}
```

The `global.` prefix routes dynamically across regions. Swapping in `us.anthropic.claude-opus-4-6-v1` uses the US regional endpoint, which covers `us-west-2`, and it needs the same header.